A staff engineer named Gabriel is the approver on a migration. He wants a clear checkpoint where he can inspect the comparison harness before further work begins, and he wants to know what happens to the harness afterward.

The Claude Code Migration Kit's 00b judge-setup prompt builds that checkpoint in. At the end, Claude stops and shows him four things: the harness, the counts of portable and internal-bound tests, the findings of the adversarial reviewers, and both validation runs, meaning the clean pass on the original code and every caught mutation. Nothing in Step 1 starts until Gabriel signs off that the judge, the kit's name for this harness, is real.

The harness is also the artifact that Step 6 runs to call the migration done. For that reason the prompt says to keep it under version control and keep it running until the end.